A grant-finder for nonprofits runs web searches and returns each funding opportunity as JSON from Claude Mythos 5. The developer designs the parser around two things read in the general structured outputs guidance: the stated order of properties and the note on citations with web search.

Neither describes Claude Mythos 5. Both cover only models later than Claude 5.5, not Claude Mythos Preview or models numbered 5.5 or lower. On these earlier models, Claude writes properties in the order the schema lists them, required or optional. It can skip an optional property and can't return to it after writing a later one. To avoid losing a value such as a deadline, the developer can mark every property as required and allow `null`, keeping in mind that each such property counts toward the limit of 16 parameters with union types per request.